**Q: If I delist my plugin from Anthropic's directory, it only hides it from new people, right? Existing users carry on as before?**

That isn't the case. Delisting a live plugin also affects people who already installed it: they stop getting updates, and their copy may be removed. You can't count on current users keeping the plugin after you select **Delist plugin** in the developer portal at claude.ai/directory/manage.

Reversing it isn't guaranteed either. **Relist plugin** is a request that may go to a reviewer and can be declined. If your aim is to change what's listed rather than remove it, update the published plugin instead of delisting it.